Eval hill-climbing, the process of iteratively improving a Claude-powered app against a fixed eval with `/claude-api hillclimb`, aims at moving a number, and that number is not always quality. The usual target is a higher quality score. Just as often, the target is lower cost or lower latency, on the condition that quality holds while the other number comes down.